Privacy.com's listing in the Claude marketplace describes the plugin as "an AI-powered virtual card agent that helps you make changes programmatically and at scale". According to the listing, this gives users deeper control over their payments. The features it names as examples of that control are spend limits, card pausing and card closing.